**What is Claude Managed Agents, in a couple of sentences?**

Claude Managed Agents is Anthropic's suite of composable APIs for building and deploying production-grade agents. It combines two things: an agent harness tuned for performance, and production infrastructure. The harness is the machinery around the model, such as the loop that asks Claude what to do, runs a tool and feeds the result back. The infrastructure is what the agent needs in order to operate in production, such as a place to run the code it writes. Anthropic says that pairing the two lets teams go from prototype to launch in days rather than months.